**Q: Claude Code asked permission to run a tool, and I typed "stop" and pressed Enter without picking an option. What did that do?**

It answered No. Claude Code 2.1.359 (January 5, 2027) changed tool and network permission prompts so that typing words other than "yes", such as "stop", and pressing Enter says No. The words you typed are not thrown away: Claude Code puts them in the message box.

This behavior has one exception. It applies outside screen reader mode, so the change did not cover prompts shown in screen reader mode. Outside that mode it works the same way for prompts about using a tool and for prompts about network access.